**Two cases that TLS termination breaks in srt**

TLS termination in Anthropic Sandbox Runtime (srt) fails for mTLS upstreams, because the client certificate is held only by the client inside the sandbox, and for certificate-pinning clients, which refuse the proxy's MITM certificate. Such hosts can be tunnelled opaquely so the client completes its own handshake with the real upstream. They must still pass the domain allowlist, and their HTTPS traffic gets neither `filterRequest` nor credential injection. Their patterns, written like `allowedDomains` entries (for instance `"internal-mtls.example.net"`), go in `network.tlsTerminate.excludeDomains`.